**What goes in `environment_id`**

Building a tide-chart generator for a sailing club, a developer has the assistant defined but is stuck on where it will run. The job needs a hosted place with restricted network access that still permits package managers and MCP servers.

Claude Managed Agents provides this as a cloud environment. In Python, `client.beta.environments.create` takes a `name` and a `config`. The config sets `"type": "cloud"` and describes network access in a `networking` object:

```python
environment = client.beta.environments.create(
    name="tide-charts",
    config={
        "type": "cloud",
        "networking": {"type": "limited", "allow_package_managers": True, "allow_mcp_servers": True},
    },
)
print(environment.id)  # env_...
```

In this example the networking type is `limited`, with both allowances set to `True`. The returned ID starts with `env_`, and it is the value to pass as `environment_id` when calling `client.beta.sessions.create`.